**Telling apart 403 errors when archiving a service account**

A 403 status from `POST /v1/organizations/service_accounts/{service_account_id}/archive` in the Claude API can correspond to more than one error code, so the status alone does not identify it. Check the `error.details.error_code` field of the response body. For the beta Archive Service Account endpoint, the value there can be `sandbox_egress_restricted` or `api_key_requester_unconfirmed`. Error handling should also cover the general HTTP errors that apply to every method.